**Runbook: auditing, changing and retiring a Claude Managed Agents agent from Ruby**

Use these steps when you inherit an agent and need to see its history, change its prompt or archive it. They assume `client = Anthropic::Client.new` and an `agent` object returned earlier by `client.beta.agents.create`. All the calls belong to the Ruby SDK's `client.beta` namespace.

**Step 1. Read the history.** An agent is immutable per version, so its past is a list of numbered versions. Print them with their timestamps:

```ruby
client.beta.agents.versions.list(agent.id).auto_paging_each do |version|
  puts "Version #{version.version}: #{version.updated_at.iso8601}"
end
```

`auto_paging_each` yields all of the versions. Every item exposes `version`, its number, and `updated_at`, a timestamp that `.iso8601` formats.

**Step 2. Make the change.** An update takes three things: the agent's ID as the first argument, its `version`, and the fields you want to alter.

```ruby
updated_agent = client.beta.agents.update(
  agent.id,
  version: agent.version,
  system_: "You are a helpful coding agent. Always write tests."
)
puts "New version: #{updated_agent.version}"
```

Type `system_:` with its underscore, because the SDK avoids shadowing `Kernel#system`.

**Step 3. Record the new number.** An update that changes the agent creates a new version and does not rewrite the old one. The number comes back in `updated_agent.version`, while your `agent` variable still holds the earlier value. Write the new number into the change record, and run step 1 again to see it listed.

**Step 4. Retire the agent when it is no longer wanted.** Archiving needs only the ID:

```ruby
archived = client.beta.agents.archive(agent.id)
puts "Archived at: #{archived.archived_at.iso8601}"
```

The returned object carries `archived_at`, which marks the time of archiving and formats with `.iso8601` in the same way as `updated_at`.